A support desk product uses Claude Haiku 5.5, Claude Sonnet 5.5 and Claude Opus 5.5 for different kinds of tickets. Its lead developer wants to read Anthropic's in-depth material on all three and expects a single file for the whole 5.5 generation.

Anthropic publishes this material as system cards, which give detailed documentation of Claude models, and each of these three models has a separate one:

- Claude Haiku 5.5: https://www.anthropic.com/document/claude-haiku-5-5-system-card
- Claude Sonnet 5.5: https://www.anthropic.com/document/claude-sonnet-5-5-system-card
- Claude Opus 5.5: https://www.anthropic.com/claude-opus-5-5-system-card

Covering the product's whole lineup therefore means opening three documents. The addresses differ in shape: the Haiku and Sonnet links include `/document/`, while the Opus link sits directly under the domain. All three also appear as individual entries on the Model cards page of the Claude Platform documentation.